# Case study: trying a higher effort level in a streaming agent

An agent built on the Claude API streams its replies, and its team wants the whole task to finish sooner. One engineer proposes testing a higher effort level and a larger model. The team has to settle four things before judging either candidate.

Both candidates cost money. They belong with fast mode, pre-warming and hedged requests among the paid latency levers, meaning changes that may cut the wait but add to the cost per task.

Nobody on the team quotes their details from memory. Availability, parameters, limits and price come from each lever's current live documentation page, and any dollar figure comes from the current pricing page. Had no verified figures been available, the candidates would have been ranked only as largest, medium or small.

Next is the quality bar, which applies to any change that can alter answers. The team's eval is its quality test. By default a candidate must score no worse than today on it, within the noise, which is the normal run-to-run variation. This team has not agreed to any loss, so the default holds. Where a drop is allowed, the floor is a number the application's owner gives, or the eval's passing score when no number is given.

The last point is the second wait. Users of this agent also watch the time to first visible output, the delay until the first text or tool call appears after any thinking. A candidate can shorten the whole task and still make that delay longer. The team named no worst acceptable value for it, so it has to stay no worse than today.